**Briefing: what to request in week one of an enterprise agent project**

Anthropic's article "Don't let infrastructure slow down your agent build" (Alexander Bricken, December 14, 2026) lists eight things that a team should request in the first week of an enterprise agent project: production data access, backend access and capacity, a test case schema and data intake, an MCP gateway, an agent runtime, an observability platform, an evaluation harness, and security and compliance requirements. Four of them concern data, systems and rules.

**Production data access.** The request is read-only access to the data sources that hold the workstream's inputs and outputs. Business unit IT or central platform infrastructure teams usually own it, and approvals and sign-offs can slow it down.

**Backend access and capacity.** The team asks for API access to every live system that the agent will call, along with each system's connection and rate limits. It also asks for a replica, so that it can load test with bursts and retries before the first production run. System owners usually hold this item. Exposing an API and provisioning the replica are the possible sources of delay.

**Test case schema and data intake.** This means an agreed schema for test inputs and expected answers, plus 5 test cases written by experts. The usual owners are the business sponsor, experts, data governance and system owners. Expert availability and data access sign-off can hold it up.

**Security and compliance requirements.** Before design starts, the team should have a written list of the information security, privacy and audit requirements for the agent and for each component. Security, compliance and audit teams usually own these, and the work can slow when the requirements are spread across several teams.